Healthcare, law enforcement, finance, and emergency services are the fields Anthropic listed on April 2, 2025 where federal agencies can work with Claude while keeping to compliance requirements for sensitive unclassified data. The arrangement that makes this possible, by Anthropic's account, is Google Cloud's Vertex AI in environments authorized up to the High level of FedRAMP, the Federal Risk and Authorization Management Program.